**Q: I ran `mcpdo connect node build/index.js` and ended up with a connection called `node`. Where did that come from, and can I choose something better?**

`mcpdo`, the experimental MCP client in `@modelcontextprotocol/inspector`, names an ad-hoc connection (one opened from a command or URL instead of a catalog entry) after its first token. That gives `node` in your case, `docker` for a Docker command, or the URL itself for an HTTP/SSE server. A connection opened from the catalog is named after its entry.

To choose the name of an ad-hoc connection, supply `@name` at connect time:

```bash
mcpdo connect @api https://example.com/mcp
mcpdo @api tools/list
```

This connection is called `api` instead of the URL.